A QA engineer for a real-estate listing writer added a test that passes whenever the call succeeds, on the theory that a successful request with reuse switched on must have stored the prompt. The test proves less than it appears to.

With automatic prompt caching in Claude's Messages API, a top-level `cache_control={"type": "ephemeral"}` asks the system to place the cache breakpoint, the end of the cached prefix. If the last block is not an eligible target, the system steps backward, without any warning, to the closest block that is eligible. If no block qualifies, caching is skipped for that request. Minimum token thresholds apply as well.

Printing the usage in the Python SDK gives the engineer more to examine than a success status:

```python
print(response.usage.model_dump_json())
```

Where the position must be exact, explicit breakpoints put `cache_control` on a chosen content block.